# Design note: access prerequisites for a Claude Academy reporting job

This note lists what must be true before a scheduled job can read course enrollments from the Admin API endpoint `GET /v1/organizations/academy/enrollments`, and how the job should verify it.

**Organization.** Only Claude Enterprise organizations are supported. A key from any other kind gets a 400 with the message `this endpoint is not supported for this organization type`. An organization with HIPAA readiness enabled can't use the endpoint either. It receives a 404 that has no remedy, so confirm this setting before investing in the job.

**Where the key comes from.** Create the key in claude.ai, in the organization whose enrollments the job should read. A key for a parent organization yields a 404 that is the same as the HIPAA readiness one. The job's alert for a 404 should therefore name both possible causes.

**Key type.** The job needs an Enterprise Admin API key. Reusing a Developer API key or a Console Admin API key results in a 401. So does a key that was disabled, deleted or only partly sent, which makes truncation in the job's configuration worth checking.

**Scope.** The key must carry the `read:academy` scope. Without it the response is a 403 reading `Missing required scopes. Got: {scopes} Needed: {scopes}`, and the solution is to create a key that has the scope.

**Startup check.** One small request tests the setup, since every parameter is optional and `limit` can be as low as 1:

```http
GET /v1/organizations/academy/enrollments?limit=1
```

If this returns one of the 400, 401, 403 or 404 errors described above, the job should stop and alert a person, because each cause lies in the key or the organization.